A developer who wants Claude to run shell commands could write a custom tool, or could adopt the `bash` schema that Anthropic publishes for the Claude API. The application executes the commands either way. The published version brings more reliable calls and more graceful error recovery, because thousands of successful trajectories with that exact signature went into optimizing Claude. This trained-in quality is the advantage of Anthropic-schema tools, a group that also includes `memory`, `text_editor`, `computer` and `browser`.